Bug tickets at a board-game subscription company tend to read: "Open this run, scroll about two-thirds down, and look for the odd shipping estimate." Whoever picks up the ticket loses time hunting for the right spot in the agent's history.

Claude Managed Agents supports linking directly to one event in the Console session viewer. Appending `?event={event_id}` to the session URL deep-links to that event. Since every persisted event carries an `id`, the app can build the link when it logs a failure:

```python
link = f"{session_url}?event={event_id}"
```

Here `session_url` is the session's Console URL and `event_id` is the `id` of the event in question. The link is useful in error reports. The person who follows it needs to be a Developer or Admin, because the viewer is restricted to those roles.